**I figured archiving just tucks a Managed Agents session out of sight while its workflow finishes in the background. Right?**

No. When an archive succeeds on a Claude Managed Agents session that has an open workflow run, the run ends. If you wanted that run to finish, archiving at that point cuts it off.

You have two ways to prepare before calling `sessions.archive()` or `sessions.delete()`. One is to ask the agent to stop its runs, which suits work you no longer need. The other is to wait until every run has ended. Don't count on an error to protect you: with a run open, either call might return a 400 even on an `idle` session, but the archive may also go through and take the run with it.